**Q: We have a big shared Google Cloud project. Should I set up Claude Code GitHub Actions there, and is turning on the Agent Platform API all it takes?**

Use a Google Cloud project dedicated to Claude Code for the trust configuration, which is the setup that lets Google Cloud accept the OpenID Connect (OIDC) token GitHub issues to your workflow. The Agent Platform API is one of five APIs to enable in that project:

- IAM
- Resource Manager
- Service Account Credentials
- Security Token Service
- Agent Platform

Once they are enabled, request model access in that same project. This applies when Claude Code GitHub Actions runs through Google Cloud's Agent Platform, selected with `use_vertex: "true"`. The Workload Identity Pool and the service account come next.